A project manager at a construction firm copies long Slack threads into claude.ai by hand whenever he wants a summary. He asks his IT lead, Dana, whether Claude could look the messages up itself.

The Slack connector does that: it lets Claude in claude.ai search a workspace's channels, direct messages, and files. Dana has two conditions to check before enabling it. First, the firm must be on a Team or Enterprise plan, because the connector is available on those plans. Second, the Claude app in Slack has to be installed in the workspace already. The order matters: a Slack admin adds the Claude app to Slack first, and the connector is enabled in claude.ai afterward. If the firm's Slack workspace doesn't have the app yet, that installation is Dana's starting point.